**Questions and Answers: Unexpected Results from the Zoom API**

The answers below come from the API Architecture guide in the rest-api skill of the Zoom plugin, a partner-built Claude plugin in anthropics/knowledge-work-plugins.

*Why does a call for a colleague's resources return code 403?*
The message "authenticated user has not permitted access to the targeted resource" means that shared access has not been granted. The affected user resolves it by enabling shared access permissions in their Zoom settings, and the app should send them there.

*When does shared access come into play?*
It applies whenever an app accesses the resources of a user other than the one who installed the app. Schedule Privilege or role-based access lets one Zoom user act on behalf of another, and the user whose resources are being accessed must have authorized shared access permissions.

*Why is an external participant's email address missing?*
Zoom shows the address of an external participant only in three cases: the participant entered it during registration; the host provided it through calendar integration, an authentication exception or a breakout room assignment; or a CSV was imported for webinar panelists or attendees.

*Why does a webhook event carry a different ID from the one the API returned?*
The meeting may have been created with the user's Personal Meeting ID (PMI). In that case the API response holds a unique meeting ID while webhook events keep referring to the PMI. The PMI is the value to pass to API endpoints for PMI-based meetings.